Hana maintains a debate club's meeting app. She needs the two speakers placed on opposite sides of the screen, and she notices that older code in the project identifies people with `participantId`.

The Zoom Apps SDK method for placing a video feed is `drawParticipant`. In immersive mode, where the app replaces the gallery view with its own layout, any participant can be drawn. The call takes `participantUUID`, which comes from `getMeetingParticipants()`, plus `x`, `y`, `width`, `height`, `zIndex` and an optional `cutout` shape that overrides the default.

```javascript
const { participants } = await zoomSdk.getMeetingParticipants();

await zoomSdk.drawParticipant({
  participantUUID: participants[0].participantUUID,
  x: 50, y: 100,
  width: 500, height: 400,
  zIndex: 1,
  cutout: 'person'
});
```

The Zoom plugin's guide in Anthropic's `knowledge-work-plugins` repository marks `participantId` as deprecated, so Hana replaces it with `participantUUID` and repeats the call for the second speaker at `x: 730`.